On Claude Sonnet 5.6, the format for a structured output belongs in `output_config.format`, written `output_config.format_` in the Ruby SDK, `OutputConfig.Format` in C# and Go, and `outputConfig.format` in Java and PHP. Projects coming from Claude Haiku 4.5 or Claude Sonnet 4.5 may still pass that value through the deprecated parameter, which triggers a 400 error unless the request includes the `structured-outputs-2025-11-13` beta header. That older parameter is `output_format`.